Twice this year a rival's price change reached Tomasz, a marketing lead at a logistics software firm, through a customer before he had noticed it himself. He wants a standing list of things to watch.

Anthropic's product-management plugin includes the competitive-brief skill, which lists what to track when monitoring competitive movements over time:

- Product launches and feature releases, found in changelogs, blog posts and press releases
- Pricing and packaging changes
- Funding rounds and acquisitions
- Key hires and job postings
- Customer wins and losses, especially your own
- Analyst and review coverage
- Partnership announcements

Job postings and key hires are on the list because they signal strategic direction. Pricing, the item that caught Tomasz out, is one of seven. After producing a brief, the skill also offers to set up a monitoring plan for competitive moves.